A key that successfully reads `GET /v1/compliance/activities` has shown only that it carries the `read:compliance_activities` scope, which opens the Activity Feed to any key. Other Compliance API targets have their own rules. Reading a flagged message takes an access token, not a key. Some Compliance Access Keys and Console Admin API keys are accepted by the Safety Case endpoints. Everything else under `/v1/compliance/*` calls for one credential type: a Compliance Access Key with the scope relevant to that endpoint.